**I'm logging `created_at` from Anthropic's key and bucket webhooks as the incident start time. That's when the thing broke, right?**

It isn't. In Claude API organization webhooks (beta), `created_at` on these events records when Anthropic first tried to send the event. For `external_key.failed` and `external_key.recovered`, which cover customer-managed encryption keys, it doesn't mark when the key failed or recovered. For `external_storage.failed` and `external_storage.recovered`, which cover customer-owned storage buckets, it doesn't mark when the daily bucket check ran.

Check your timestamp parser as well, because the value can include fractional seconds, as in `2026-11-20T09:14:07.482913Z`. If you need a bucket's check time, get the bucket and read `status.last_checked_at`.